A workspace administrator notices that a sales rep who works with Google Drive files in Claude all day shows no file transfers in the usage report, and he wonders whether tracking is broken.

The report draws on two fields of the Claude API's beta List User Activity endpoint, `GET /v1/organizations/analytics/users` (Claude Enterprise plan, `read:analytics` API key scope). `connector_file_download_count` counts the user's completed connector file downloads into any product, and `connector_file_upload_count` counts completed connector file uploads from any product.

File content that a connector takes or returns inside a tool call does not count, which leaves out the Google Drive, Gmail and Microsoft 365 connectors. That explains the rep's row. A transfer on a day when the user had no other activity is not reported either. The administrator should label these columns with both exclusions rather than present them as all file movement.